**Rendering context and Collaborate mode signals in a Zoom app**

A Zoom app that works with an immersive or camera rendering context can find out that the context has opened from a Layers event in the Zoom Apps SDK called `onRenderedAppOpened`. An app that needs to follow the state of Collaborate mode uses a different subscription, which fires on state changes in that mode and is named `onCollaborateChange`.

```javascript
zoomSdk.addEventListener('onRenderedAppOpened', (event) => {
  console.log('Rendering context ready');
});

zoomSdk.addEventListener('onCollaborateChange', (event) => {
  console.log('Collaborate state:', event);
});
```